A general counsel at a biotech startup worries that a junior reviewer might wave through a cheap supplier contract that quietly hands over the company's inventions, since the dollar amount is too low to reach her desk. The cold-start-interview skill in Anthropic's commercial-legal plugin, published in the claude-for-legal GitHub repository, asks users without an existing escalation matrix what triggers an escalation regardless of dollar value. It lists typical answers: unlimited liability, IP assignment to the counterparty, and anything on the playbook's "never accept" list. She could name the second of these. Two practical questions follow. Claude asks how people escalate today (Slack, email, a ticket, a standing meeting) and what turnaround is realistic (same day, 24 hours, end of week).